**Is the smallest advisor cap worth its truncation rate?**

About one call in ten was truncated when Anthropic tested the minimum cap of 1024 on a hard reasoning benchmark, in exchange for roughly 10x less advisor output (~370 to 480 tokens). Doubling the cap gave ~630 to 840 tokens, roughly 7x below the uncapped ~4,200 to 5,900, with near-zero truncation and no detectable quality degradation. With only 40 samples per configuration, accuracy gaps were noise, so run your own check. The recommended starting value is therefore `max_tokens: 2048` on the advisor tool definition (`advisor_20260301`, Claude Messages API, beta).